**Only half of our self-hosted runners will go through the new Agent Proxy. I assume the others can stay on their old Claude Code version?**

They can't. Before you issue the first Agent Proxy key for a self-hosted environment, every runner in that environment needs Claude Code v2.1.352 or later, and that includes the runners that won't use the proxy.

The trigger is the environment having a key. From that point, a new session on a runner that started with an outdated Claude Code can fail with `Required update to continue`, and sessions already running can fail too.

Update all runners first, then issue the key for the self-hosted Agent Proxy, which is in public beta. Plan the timing, because replacing or stopping a runner interrupts its sessions and can lose unpushed work.